At the end of each chess lesson, a coaching agent runs a cleanup script that deletes outdated notes about the student's openings. The notes are memories in a memory store on Claude Managed Agents (beta, header `managed-agents-2026-04-01`), and the script calls the Claude API from a cloud sandbox with `limited` networking. The delete fails with a 403 that starts:

`Requests sent from a sandbox with restricted network access are not allowed to create, change or delete memory stores or memories.`

This message covers memory store, memory, and memory version requests that make a change. Requests refused because another organization owns the key get different wording, beginning `This credential's organization is not allowed from this sandbox or network.` In either case the developer moves the call out of the sandbox, since adding hosts to `allowed_hosts` fixes neither.